**Three questions before fixing a slow meeting page**

A support engineer named Tomás receives a ticket that says only, "The meeting on our website is slow." Before suggesting a fix, he needs to know what to ask the customer.

The Zoom plugin for Claude, in Anthropic's knowledge-work-plugins repository, has a reference called "Web: Performance and CPU (Meeting SDK)". It says to clarify the integration first, on three points:

1. Whether the integration uses Client View or Component View.
2. The expected participant count, and whether gallery view is required.
3. The target devices, such as low-end laptops, thin clients or mobile browsers.

These questions follow from how the reference frames the problem: common Zoom Meeting SDK web questions come down to resource usage and rendering constraints, and rendering several videos in a browser is CPU-heavy. Tomás sends the three questions back on the ticket before changing any code.